Effort reduction from `medium`, the default for Claude Opus 5.5, to `low` was measured by Anthropic on September 24, 2026 with a single agent on the Claude API. The results differed by workload:

| Benchmark | Typical-task time | Score |
| --- | --- | --- |
| DRACO (deep research) | 84% less | 13.3 points lower |
| Humanity's Last Exam | 30% less | 3.4 points lower |
| Physics set | 47% less | 14.0 points lower |

A typical-task figure is the median, over tasks, of each task's ratio between the two configurations.